A concert-venue chain drafts staff briefings through Amazon Bedrock and is opening an office on another continent. Its developer has two questions: what the model string becomes when the briefing tool leaves Claude Haiku 4.5, and whether the newer model is served near the new office.

The tool calls the `bedrock-mantle` endpoint, where its current ID is `anthropic.claude-haiku-4-5`. The Claude Haiku 5.5 replacement on that endpoint is `anthropic.claude-haiku-5-5`. It has no `global.` prefix, which appears in the ID for the separate `bedrock-runtime` endpoint.

For the location question, AWS publishes a model card for Claude Haiku 5.5 that lists the regions in which each Amazon Bedrock endpoint serves the model:

https://docs.aws.amazon.com/bedrock/latest/userguide/model-card-anthropic-claude-haiku-5-5.html

The developer should read the regions given for `bedrock-mantle`, as that is the endpoint the briefing tool uses.